`claude-3-5-haiku-20241022` (Claude Haiku 3.5) was retired on Feb 19, 2026, and `claude-3-haiku-20240307` (Claude Haiku 3) followed on Apr 20, 2026. The two Claude 2 models went earlier and together: `claude-2.1` and `claude-2.0` were retired on Jul 21, 2025. These retirements apply to the Claude API, Claude Platform on AWS, Microsoft Foundry and Claude Models on Google Cloud (Anthropic managed), and not to Amazon Bedrock or Google-managed Google Cloud, which set dates separately.